`--workspace-id` makes the `ant` CLI send its value as an `anthropic-workspace-id` header, and the `ANTHROPIC_WORKSPACE_ID` variable has the same effect. The CLI still does this when it targets Claude Models on Google Cloud (Anthropic managed), whose requests must not carry that header. Leave the flag and the variable unset. Choose the workspace with `--google-cloud-workspace-id` or `ANTHROPIC_GOOGLE_CLOUD_WORKSPACE_ID` instead.